**`--use-anthropic-git-proxy`**

`--use-anthropic-git-proxy` makes the Claude Code self-hosted runner clone repositories on github.com via the Anthropic git proxy instead of customer-managed git auth. It is off by default, and the environment form is `CLAUDE_RUNNER_USE_GIT_PROXY=1`. The runner refuses to start unless it has `--capacity 1` and git 2.32 or later. The flag also requires Claude Code v2.1.267 or later, and it supersedes the URL rewrite flags, `--git-host-rewrite` and `--git-ssh-rewrite`. Self-hosted environments are in public beta on Team and Enterprise plans.

```
--capacity 1 --use-anthropic-git-proxy
```